The harbourmaster of a small marina comes back from lunch to three actions awaiting her decision: a shell command, a call to a connected billing service, and a call to the marina's own berth-lookup function. Her developer had planned three reply routines, each sending its own request.

Claude Managed Agents needs just one. The `user.tool_confirmation` event answers all three kinds of call: `agent.tool_use` for built-in tools, `agent.mcp_tool_use` for tools from an MCP server, and `agent.custom_tool_use` for tools the application runs. Several confirmations fit in one `events` request, each pointing at the `sevt_...` ID of its triggering event:

```json
{ "type": "user.tool_confirmation", "tool_use_id": "sevt_abc123", "result": "allow" }
{ "type": "user.tool_confirmation", "tool_use_id": "sevt_def456", "result": "deny", "deny_message": "Use the draft invoice instead" }
```

The optional `deny_message` reaches the agent as the rejected tool result, so it can change its approach.